**Per-attempt settings and permitted models**

A retry on a second model may need a different `max_tokens` than the original Claude Messages API request used. The developer can change settings like that one for an individual attempt. The choice of model is narrower, since only the requested model's permitted fallback models are allowed. Both the model name and any changed settings belong to an entry of the `fallbacks` list in server-side fallback, a beta feature. A Python entry for a `claude-opus-5-5` request that names only the model looks like this:

```python
{"model": "claude-opus-5"}
```